**Passing W3C trace context through a custom proxy in Claude Code**

If `ANTHROPIC_BASE_URL` sends Claude Code's traffic to a custom proxy, W3C trace context can be carried along in two forms. One is the `traceparent` header, added to model requests made by the conversation and its subagents and to MCP requests over `http` and `sse`. The other is the `TRACEPARENT` environment variable, which is set for some local commands, among them Bash, PowerShell, and hook commands. Both appear only while tracing (a beta feature) is active. To enable this propagation, give the value `1` to `CLAUDE_CODE_PROPAGATE_TRACEPARENT`.